**Anthropic's prompt generator tool**

The prompt generator tool was released by Anthropic on May 10, 2024, and it was made available through the Developer Console. The date, the tool and its location are given together in a reference answer from the evaluation set of the Claude Cookbook's Retrieval Augmented Generation guide, which was published on July 2, 2024.